**Avoiding missed events when reconnecting to a Managed Agents session**

Reading a session's history and only afterwards subscribing to live events leaves a gap, and anything emitted during it may appear in neither. A Python client for Claude Managed Agents closes the gap by reversing the steps, on its first connection and after each dropped one. The live subscription is established first through the beta async call `sessions.events.stream`, and the past is then fetched with `sessions.events.list`.

```python
async with await sessions.events.stream(session.id) as stream:  # first
    async for event in sessions.events.list(session.id):        # second
        ...
```